**Who approves a wider remit or a new member for MCP filesystem work**

If the group aligning Model Context Protocol (MCP) Resources with filesystem semantics wants to take on work beyond its current remit, it cannot authorize that alone: Core Maintainer approval is required. Someone who wants to be admitted as a member goes through a different authority, the WG Member sponsors. In the decision rights of the MCP Filesystems Working Group, these two cases are called scope expansion and WG Member approval.